The Development Partner Program is an optional Anthropic program for organizations. An eligible organization that takes part voluntarily shares its Claude Code sessions with Anthropic, which may use them to improve its services, including for model training. Anthropic describes it as a transparent way to help shape the future of Claude while the organization keeps control over its data. Accounts covered by Anthropic's zero data retention agreement are not eligible for the program.